**`ask-session` still prompts every time on Claude Desktop v1.21459.0**

*I set a plugin tool's permission to `ask-session` on v1.21459.0, expecting one approval per session. Users get prompted on every single use. Did I misconfigure something?*

Probably not, because that matches how the release behaved. Claude Desktop v1.21459.0 (2026-07-14) started accepting `ask-session` as a new value for `orgPluginSettings[].tools.permission`, the permission subfield for tools in the organization plugin settings. In that release, though, the once-per-session approval flow was not yet enabled. The app accepted the value and treated it as `ask`, which shows a prompt on every use.

On v1.21459.0, then, `ask-session` and `ask` gave users the same experience, and the repeated prompts do not point to an invalid value.